**The `fallback` block at the start of a takeover response**

A `fallback` block opens the response when another model takes over a refused turn under Resumable Messages, a Claude API beta. The takeover happens when the retry carries the resumption token and its `messages` ends in all the complete blocks of the turn, those from the refused response included. The client doesn't create a new message for this output. It adds the response's `content` to the `assistant` message that already holds the turn's blocks.